"Whom do I ask?" wonders a contractor building a weekly digest of administrative changes for a bicycle-rental startup. The startup calls the Claude API from a Claude Console organization that is standalone, meaning it has no parent organization above it. The contractor had read that a "primary owner" must approve the step, but that is the rule for Claude Enterprise.

The digest can draw on the Activity Feed, the Compliance API's record of who did what and when. For an eligible standalone Claude Console organization, an organization admin enables the Compliance API, so the request goes to one of the startup's admins.

Eligibility is a condition of this rule. Other organizations, including those with Enterprise Frontier Safeguards, should follow Anthropic's setup instructions for the Compliance API. Timing matters too: activity recording is not retroactive, so earlier activity is not backfilled, with Access Transparency events as an exception.